A developer maintains a spending dashboard for a language-tutoring app that uses several Claude models. The code multiplies each model's input price by 0.10 to price tokens read from the prompt cache, and it overstates that line for the newer models.

A cache read is the reuse of prompt content that was previously stored through prompt caching, and its price differs by model. As a share of the base input price, it is:

- **2.5%** on Claude Fable 5.2, Claude Mythos 5.2, Claude Fable 5.1, and Claude Mythos 5.1
- **5%** on Claude Opus 5.6, Claude Opus 5.5, Claude Sonnet 5.6, and Claude Sonnet 5.5
- **10%** on other models

The dashboard needs a per-model rate. Claude Fable 5.2, at $8 per million input tokens, reads from cache at $0.20. Claude Opus 5.6, at $4, also comes to $0.20, and Claude Sonnet 5.6, at $2, comes to $0.10.